**Q: Need a pre-flight list: which features stop working when Anthropic Human Review goes off in a Claude Platform workspace?**

Check these three before you change the setting:

1. **App Attest** doesn't work in a workspace with Anthropic Human Review off.
2. **Claude Managed Agents dreams** stop. No workspace with review off runs them, however it is configured.
3. **Claude Managed Agents sessions** can stop, and that applies to sessions that already exist as well as new ones. They run only if you use Claude Platform directly, the workspace uses Enterprise Frontier Safeguards for your own organization, and no user profile is attached.

The Batch API is also unavailable with review off if your organization has a Legacy Zero Data Retention (ZDR) arrangement.